**Q: `openssl` says the server certificate on one of our Claude Enterprise MCP tunnel installs has 12 days left. It's supposed to auto-renew. Normal?**

No. On the setup token or "Your own CA" option, the daily renewal signs a new certificate once 30 days or less remain, so a working install shows a date about 30 days away or more. Twelve days, or a date in the past, signals that the certificate expired or didn't renew, and you should troubleshoot it as such. On Helm, the `mcp-tunnel-cert-renew` CronJob runs the renewal. On Docker Compose, only the first host renews.

Look at your other installs as well, one at a time. A distant date on those isn't proof that renewal works, so recheck each when its date is under 30 days away.